**Starting a session works, changing it doesn't**

*My orchestrator launches Claude Managed Agents sessions on Claude Platform on AWS without trouble, but it isn't allowed to modify or clean up those same sessions. It has `CreateSession`. What's missing?*

`CreateSession` authorizes only `POST /v1/sessions`. Each later step of the session lifecycle has its own AWS IAM action under the `aws-external-anthropic` prefix:

```text
POST   /v1/sessions               CreateSession
POST   /v1/sessions/{id}          UpdateSession
POST   /v1/sessions/{id}/archive  ArchiveSession
DELETE /v1/sessions/{id}          DeleteSession
```

Add `UpdateSession` so that the orchestrator can modify a session; sending events with `POST /v1/sessions/{id}/events` needs it too. For cleanup, grant `ArchiveSession`, `DeleteSession` or both, depending on which route your code calls. Archiving and deleting a session are authorized separately, so `UpdateSession` covers neither of them.